Changing capitalization won't help when a deferred tool stays hidden from a regex search in the Claude API, because case is ignored. The cause is that the pattern finds nothing in the tool's name, its description, or the names and descriptions of its arguments, all of which get searched. This one-line Python check reproduces a match attempt, and it mirrors the `re.search()` patterns used by the regex tool search tool, `tool_search_tool_regex`:

```python
import re; re.search(r"get_.*_data", "get_weather_data", re.IGNORECASE)
```